An archive-digitization service expects a heavy month from a historical society with thousands of letters to transcribe. The account manager advises the society to approve the app again and skip the limit, expecting that to clear the way.

Under Linked billing, the beta Claude API feature that bills an app's usage to the customer's Claude organization, skipping doesn't clear anything. **Continue without a limit** simply saves no new spend cap, the monthly amount that the app can bill that customer. If the society saved a cap for this app before, that cap still applies. If it never did, its default cap applies instead. Different cap rules hold until the app is live. The better advice is to enter a higher amount during approval, or to change the cap on the Linked platforms page.